A school's timetable agent clicks through an aging scheduling program, pulls room data from connected servers, discards stale lookups as it works, and loses its "publish" function once a term is locked. The developer asks which of these behaviors need attention on Claude Sonnet 5.6.

All four do, regardless of the model the Messages API code starts from:

- **Screen control:** move to the computer use toolset if the agent uses an earlier version of that tool.
- **Connected servers:** rename any MCP server that the API rejects.
- **Withdrawing "publish":** use `tool_removal` blocks to remove a tool mid-conversation.
- **Discarding lookups:** test agents that clear tool results.

Fallback needs a check too, because a fallback model must also accept the request. Claude Sonnet 5 doesn't accept mid-conversation tool changes, which matters for this agent's "publish" removal.